**Can Claude in my browser use desktop extensions?**

*I only ever use Claude on the web. I assumed I could switch on a desktop extension there and have it tidy my local documents.*

That won't work from the web interface, because desktop extensions require the Claude Desktop app. They are the type of connector that runs locally on your computer, and they let Claude interact with local applications, your file system and native features on macOS or Windows.

Organizing documents is one of the things they cover: local file access lets Claude read and organize them. Other examples are browser control, for automated web tasks, and native application integration, for working with the desktop apps on your machine. Install Claude Desktop, then look under Settings > Extensions.